**Q: How do Claude Code teammates know who's doing what? Do I hand out every job myself?**

You don't have to. In agent teams, which are experimental and enabled with `CLAUDE_CODE_EXPERIMENTAL_AGENT_TEAMS=1`, a shared task list coordinates the agents that have the Task tools. The lead, your main session, creates the tasks, and each one is pending, in progress, or completed.

Work gets distributed in two ways. The lead can assign it explicitly, and you can tell the lead which task goes to which teammate. Teammates can also self-claim: one that finishes a task picks up the next task that is both unassigned and unblocked.

The list applies only to agents with the Task tools. Agents without those tools coordinate by sending messages instead.